**`request blocked: no rule` in Claude Tag**

An HTTP 403 reason beginning `request blocked: no rule` has more than one possible cause in Claude Tag. It can mean that Claude can't use a federated connection in the current Slack channel because the channel includes a guest, is shared with another company, or is shared across Enterprise Grid workspaces. The same reason also appears when the host isn't allowed. Like other "request blocked" messages, it marks a deliberate refusal, so retrying won't help.